Before a big release, a Claude Ship admin named Owen wants Claude to look harder at pull requests in the mobile app's repository, while every other repository stays as it is. After the release, he wants the app to go back to whatever the company uses.

Claude Code Review allows a review level, meaning how thorough each review is, for a single repository. On the **Organization settings > Claude Ship** page of claude.ai, Owen clicks **Edit** on the repository's row and selects a **Review level** there, such as Deep. The level saves as soon as he selects it, and it applies to reviews that start after the change. Deep takes the longest and costs the most.

When the release ships, he opens **Edit** again and selects the first option, **Default**, which makes the repository follow the organization's level.